The `index` field in a streamed Claude API response identifies which content block a text delta applies to. A text delta (`text_delta`) is a piece of streamed text delivered in a `content_block_delta` event. With `index`, a client can track and update the content of that specific block as the response streams in. This description follows a reference answer in the Claude Cookbook's retrieval augmented generation (RAG) guide, published July 2, 2024.